Priya is general counsel at a furniture maker. Last month she described her company while setting up another of Anthropic's legal plugins. Now she is installing the intellectual property one and does not want to type the same background again.

She should not have to. The cold-start-interview skill of `ip-legal`, in the GitHub repository anthropics/claude-for-legal, runs the setup interview. It tells Claude to look for a shared company profile at `~/.claude/plugins/config/claude-for-legal/company-profile.md`. When that file exists, Claude reads it and shows a one-line confirmation: "You're [name], [practice setting], at [company], [industry], operating in [jurisdictions]. Right? (Or say 'update' to change the shared profile.)"

If Priya confirms, Claude skips the company questions and moves straight to the ones specific to the IP plugin. If her jurisdictions have changed, she says "update" to change the shared profile.